**What was promised to that customer?**

A freelance web developer named Tomás is picking up a project he paused weeks ago. He remembers several calls with the client's company but can't recall which tasks he agreed to take on, or what the client's designer said about the layout.

The Circleback plugin for Claude Code is built for this kind of recall. According to its listing in the Claude plugin marketplace, it lets a user search their entire conversational history from inside Claude Code. The listing names three purposes: finding relevant context from past meetings, reviewing action items (the follow-up tasks a meeting produces), and recalling what was discussed with specific people or companies. Tomás's two gaps match the last two. He can review the action items from his client calls, then search by the designer's name or the company's name for earlier discussions.